Adding a new health entry or changing an existing one is outside what Claude can do on an Android device. Claude is able to read the data and analyze it, and the stored entries stay as they are. That is the read-only limit on Claude's use of Health Connect, the Android platform that centralizes health and fitness data. The beta itself is open to US users on Pro, Max or Ultra plans with Android 14 or later.